From the same terminal that she uses to run a crossword-hint app, an admin tries to remove an old trace export target with the command-line tool. The request fails, even though she signed in moments ago.

The target is an OpenTelemetry destination, the setting that tells the Claude API which OTLP endpoint receives its spans. On the Claude API, a failed request to add, change, or delete a destination calls for a look at the environment. When `ANTHROPIC_API_KEY` is set, both the SDK and the CLI send that key in place of the sign-in or token. Her terminal has the variable set for the app, so she clears it and runs the request again:

```bash
unset ANTHROPIC_API_KEY
```

The role matters too. Adding and changing destinations takes the admin role in a Claude Console organization, while the developer role can view them.